**I've been putting `?` after every Claude call in my Rust batch tool. Now I'd like to log rate limits and timeouts and keep going, while anything else still bubbles up. What does that look like?**

Replace the `?` with a `match` on the result. In the Claude API Rust SDK, a rate limit arrives as `CallError::Api` whose `kind()` is `ApiErrorKind::RateLimit`, and a timeout has its own variant, `CallError::Timeout`:

```rust
use anthropic::{ApiErrorKind, CallError};

match client.messages().create(params).await {
    Ok(message) => println!("{}", message.text()),
    Err(CallError::Api(error)) if error.kind() == ApiErrorKind::RateLimit => {
        eprintln!("Rate limited: {error}");
    }
    Err(CallError::Timeout(error)) => eprintln!("Timed out: {error}"),
    Err(error) => return Err(error.into()),
}
```

The last arm catches everything else, including API errors of other kinds, and returns it to the caller. The SDK also retries failed requests itself.